**Questions and Answers: What `crm-autopilot` Leaves Alone in HubSpot**

*What sets the limits on the skill?*
The `crm-autopilot` skill, found in the Small Business plugin in Anthropic's GitHub repository anthropics/knowledge-work-plugins, includes a reference file called `hubspot-fields.md`. It names the specific HubSpot objects, properties and activity types that the skill reads and writes. In the file's words, "everything else in HubSpot is untouched."

*Can the skill change a contact's lifecycle stage?*
It cannot under its rules. Lifecycle stage, owner and lead source are user-managed fields, and the skill is told never to overwrite them. The contact properties that it does write are `email`, `firstname`, `lastname` and `company`, and writing any other contact property is ruled out.

*Can cleanup move a deal to another stage or reassign it?*
The cleanup rules forbid both. During cleanup the skill must never write `dealstage`, `pipeline` or `hubspot_owner_id`. The reason given is that these fields are owner-managed.

*Do custom deal properties fall under the same rule?*
They do. Any custom property is on the never-write list for cleanup, alongside the three named fields.

*Is there a property that the skill is told not even to search for?*
There is one. According to `hubspot-fields.md`, HubSpot has no `hs_lastactivitydate` property, and the skill should not look for it. The file says that HubSpot's "Last Activity Date" on the deal object is `notes_last_updated`, which the skill reads to detect stale deals.